**Q: Sometimes Claude Code connects fine but then nothing comes through. I assumed it would try ten times like with other errors, but it gave up much sooner. Why?**

A stalled response stream has a tighter limit. Claude Code retries a stall in two situations: when the response headers have arrived but none of Claude's response has, and when Claude has finished thinking but hasn't started any text or tool call. In both cases, Claude Code aborts the stalled connection and streams the request again at most once.

If the response stalls a second time after thinking finished but before any text or tool call, the turn ends with `The response stalled before a response was produced`. Versions before v2.1.227 worded that as `Response stalled while thinking, before producing a response`.